For a team of 10 engineers, the choice between writing an in-house agent harness and adopting an existing orchestration layer decides where engineering time goes. Greptile, whose AI agents review pull requests, weighed the in-house option and set it aside. CEO Daksh Gupta concluded that the value lay in putting all of the company's time into better code review tools. According to Anthropic's case study, the orchestration layer that Greptile adopted so it could focus on its domain expertise was the Claude Agent SDK.